At a systematic manager, the head of technology has three small AI trials running beside the firm's regular workflows. The board wants to know whether that puts the firm ahead of its peers.

Anthropic's guide "The AI investment firm" offers a yardstick. According to the guide, the investment firms furthest along on the AI adoption curve have already moved past piloting AI at the edges of their processes. They are rebuilding their operating model, which the guide describes in three parts: how the work is divided, who does it, and how it is controlled.

Measured that way, side trials match the stage that the leading firms have left. To answer the board, the head of technology can go through the three parts and ask whether the division of work, the assignment of it, or its controls have changed.